The detail page of an MCP tunnel in the Claude Console is divided into a **Connection** section and a **Certificates** section. Connection holds two fields, **Domain** and **Token**. Domain is the value assigned to the tunnel, in the form `abcd1234.tunnel.anthropic.com`. The proxy, the part of the tunnel stack in your network that maps routes to MCP servers, uses subdomains of that value as its routes. MCP tunnels on Claude Platform are in research preview and carry traffic to MCP servers running in a private network.